**Questions and answers: the `managed-agents/` folder in anthropics/healthcare**

*Does the Claude for Healthcare repository ship agent templates for the Managed Agents API?*

No. Anthropic's anthropics/healthcare repository on GitHub has a folder named `managed-agents/`, but it holds no templates. The folder's README states "Nothing here yet."

*What is the folder reserved for?*

It is a placeholder for `agent.yaml` templates. These would target the Managed Agents API, whose endpoint is `/v1/agents`.

*Would those templates introduce new healthcare skills?*

The stated plan is for them to use the skills that the repository's plugins already have. Those include `fraud-detection`, which screens a Medicare/Medicaid claims corpus for fraud, waste, and abuse and produces ranked, fully-cited investigation referrals; `contracts`, which answers a question across a corpus of contract documents with verified citations; and `clinical-note-extract`, which pulls structured data from clinical notes with span-level provenance and null-safety.

*If the skills are the same, what would change?*

The deployment would change. The folder's README describes the planned templates as "the same skills as the plugins, deployed behind a customer's workflow engine instead of an interactive Claude Code session."

*What can a team use from the repository while the folder is empty?*

The Claude for Healthcare plugin can be installed. It is a single plugin covering payer, provider, pharma, and general engineering work, with hosted MCP servers connected, and its skills load only when relevant. The repository's quick start gives these commands:

```bash
/plugin marketplace add anthropics/healthcare
/plugin install healthcare@healthcare
```

A team that wants these skills behind its workflow engine through `/v1/agents` will find no `agent.yaml` file to copy from `managed-agents/` while the folder remains a placeholder.